Mei runs customer support for an online bookshop. Her new Zoom virtual agent campaign works on the website, yet it does not work in the shop's Android app, and she wants to tell the app developer what to check.

The case appears as "Campaign Works on Web but Not Mobile" on the Android troubleshooting page of the virtual-agent skill in the Zoom plugin, a partner-built Claude plugin in Anthropic's `knowledge-work-plugins` GitHub repository. The page lists two things to verify.

One is targeting: the campaign's targeting should include mobile. Mei starts there and confirms whether mobile is covered.

The other is the API key/environment pair. The same pair should be used in the WebView build, which is the Android build that displays web content inside the app. Her developer compares the key and environment in that build with the pair used on the web.